Git LFS is one of the Git features that agents in self-hosted Claude Managed Agents can't use. SSH is another, and a repository is attached to a session with its HTTPS URL and an access token. Agents also can't push tags or delete branches. Compare your repositories with the product's Git settings and limits to find out whether they rely on something that isn't supported.